**Q: My understanding is that the ticket-triage skill in Anthropic's customer-support plugin is for the moment a ticket first lands, before anyone has picked an owner for it. Is that right?**

Yes. The skill's own description says to use it "when a new ticket comes in." It names four needs that call for it. The ticket may need categorization. It may need a priority level, assigned on a scale from P1 to P4. Someone may need to decide which team should handle it. Or the ticket may need a check for whether it is a duplicate or a known issue, a check that happens before routing. The customer-support plugin is published in Anthropic's anthropics/knowledge-work-plugins repository on GitHub.